A documented vendor API has a limited role in the build-connector skill of Anthropic's Small Business plugin. The skill treats it as context on what is technically possible and never as a path for Claude to hand-build an integration against. Finding one does not end discovery, and neither does failing to find one. In both cases the skill's discovery file has Claude continue to the next section, which checks for a scheduled export.